Calling Delete project on a project in claude.ai's new projects experience deletes the project together with its remote sessions, and a session that is running stops. That coverage has an exception: some of the project's remote sessions can remain afterward. Claude Enterprise organizations, the only ones with access to this Compliance API endpoint, should therefore not read a successful call as proof that every remote session was removed.